Moving away from a permanent key, the maintainer of a Python meeting-notes summarizer searches the Anthropic SDK for a special argument that accepts temporary tokens. None is needed. On Claude Platform on AWS, a short-term API key, which is a time-limited token generated from AWS credentials, goes to the SDK exactly as a key generated in the AWS Console does, through `api_key`:

```python
from token_generator_for_aws_external_anthropic import TokenGenerator
from anthropic import AnthropicAWS

token = TokenGenerator(region="us-west-2").get_token()

client = AnthropicAWS(api_key=token, aws_region="us-west-2")
```

`TokenGenerator` comes from AWS's Python token-generator library, and `AnthropicAWS` is the SDK's beta client for this platform. In the summarizer, the credential-holding process would call `get_token()` and the separate worker would build the client. If one process does both, SigV4 request signing is usually simpler. The SDK never refreshes the token automatically, so expiry calls for a new token and a new client.